**`active` status blocks an External Storage delete**

`active` is the bucket status under which Anthropic refuses to delete an External Storage, its record of a customer-owned Amazon S3 bucket used with Enterprise Frontier Safeguards (EFS, beta). A bucket is active when a Claude workspace is set to use it. Status isn't the only obstacle: if your organization's policy lists the bucket, the Admin API delete stays refused until you take the bucket out of that policy.